**`/effort` saves a default per model in Claude Code**

`/effort` began storing the default effort level separately for each model in Claude Code 2.1.251 (August 28, 2026). After this change, switching models did not disturb a model's saved choice, because every model kept its own setting.

```
/effort
```

A later release, 2.1.257 on September 1, 2026, added `s` inside `/effort` to change effort for the current session only, matching `/model`.